Turning on async tools for a Claude Managed Agents (beta) session takes one extra line in the parameters that a Rust program sends to start the session. After the agent and environment IDs are set and `.build()` has run, the Anthropic Rust SDK accepts the setting on `SessionCreateParams`. The line is `.async_tools(BetaManagedAgentsSessionAsyncToolsParams::enabled())`.

```rust
let base = SessionCreateParams::builder()
    .agent(&agent_id)
    .environment_id(&environment_id)
    .build();
let params = base.async_tools(BetaManagedAgentsSessionAsyncToolsParams::enabled());
let session = client.beta().sessions().create(params).await?;
```